**Q: I came across something called Analytics Agent in the Claude marketplace. What is it, and who makes it?**

Analytics Agent is a plugin made by Atlan. The Claude marketplace files it under two categories, Data and Databases. Its purpose, as Atlan describes it, is to build an agent that answers your data questions. You have two ways to use it: you can run it on a demo, or you can point it at your own data. After the agent is set up, you put questions to it and can build a dashboard. The plugin's listing carries an "Add to Claude" button.